**Q: An engineer moved from one RBAC group to another in the middle of the month. When I filter Claude Enterprise token usage by group, where does her usage land?**

It depends on the day of the usage. With the `rbac_group_ids[]` filter on the legacy `GET /v1/organizations/analytics/usage_report` endpoint, a row matches when the user belonged to any of the listed RBAC (role-based access control) groups on the UTC day the usage occurred. Her current membership is not what counts. Filtering on her old group picks up her usage from the UTC days when she was a member of it.

The filter accepts tagged RBAC group IDs (`rbac_group_...`) or bare group UUIDs:

```
GET /v1/organizations/analytics/usage_report?starting_at=2026-03-01T00:00:00Z&rbac_group_ids[]=rbac_group_...
```

Usage with no group attribution never matches this filter.